**Q: I heard DoorDash teams that miss the "3 to 5x faster" target get blamed for it. True?**

That does not match how DoorDash co-founder Andy Fang described it to Anthropic's Boris Cherny. Fang had challenged his organization to "try to get projects done in 3 to 5x less time" using AI. At the time of their Office Hours conversation, DoorDash was handpicking a couple of teams to take on that charter and dive deep, and it did so in what Fang called a blameless way. The target was presented as a stretch goal. The company wanted to maximize effort, and it also wanted to maximize what it learned about the friction and hurdles the teams faced.